After a busy quarter of vendor contracts, the privacy counsel at a logistics firm asks whether anything agreed in them has outrun what the public policy says.

The policy-monitor skill in Anthropic's privacy-legal plugin (claude-for-legal repository) reads reviews of data processing agreements (DPAs) that were signed or approved. From each, the sweep extracts four things: subprocessors added, data locations agreed to, processing purposes covered, and any obligations to data subjects created by the DPA terms. It flags new processing categories, new data locations, and obligations inconsistent with the policy. It also flags subprocessors not listed in the policy, but only if the policy names its subprocessors. A DPA signed with a subprocessor not listed anywhere is one of the skill's own examples of how policy drifts behind practice.